# Decision guide: Claude Opus 5.6 or Claude Opus 5.5 on Amazon Bedrock, by data retention

Claude Opus 5.6 belongs to the Covered Models, which carry a 30-day data retention requirement unless the customer qualifies for zero data retention. Find the case that matches your account.

**Retention of prompts and responses is acceptable to you.** You can run Claude Opus 5.6 in a retaining mode such as `aws_review`. A retaining mode is the only way the model runs for an account that neither Anthropic nor AWS has confirmed for zero data retention.

**You need zero data retention and have no confirmation yet.** Keep using Claude Opus 5.5, and ask your account team whether you qualify. Move to Claude Opus 5.6 only after your AWS or Anthropic account team confirms the account.

**You are eligible for Enterprise Frontier Safeguards on Amazon Bedrock.** Your own use of Claude Opus 5.6 can then qualify for zero data retention, and no Amazon S3 bucket is needed for that. Have AWS confirm that zero data retention is on for your account before you depend on it. Where a bucket is already connected, ask AWS whether this model's data goes to it. The Cyber Verification Program sets its own requirements.

**You run in AWS GovCloud (US).** Zero data retention is the only form in which Claude Opus 5.6 is offered there, and it is offered to customers eligible for Enterprise Frontier Safeguards. Setting up Enterprise Frontier Safeguards is not a step toward this access. Your AWS account team can tell you whether your account may use the model in GovCloud.